A university lab's systems technician maintains an old shared workstation where students run Claude Code. The machine has a dated npm, and he put a small script in front of it years ago. Before updating Claude Code, he wants to know whether plugins that come from npm will still install.

Claude Code 2.1.354 changed the requirements. Plugins installed from npm need npm 7 or later, so he should check the workstation's npm version and upgrade it if it is older.

His script matters as well. A wrapper around `npm` has to meet two conditions: it must pass on the `NODE_OPTIONS` environment variable, and it must stay in the same folder. He checks the script against both conditions before students install npm plugins on 2.1.354 or later.